Mei tests software for a company that makes connected conference speakers. She is writing test cases for the stretch when a speaker keeps asking Zoom whether the user has approved it yet, and she needs to know every reply to cover. The Zoom plugin's OAuth guide lists four polling outcomes for Zoom's Device Authorization Flow, in which a browserless device repeatedly calls `POST /oauth/token`.

A reply of `authorization_pending` means the device should keep polling, since the user has not authorized yet. With `slow_down`, it should increase the interval between requests. On `expired_token`, it has to restart the flow. A response holding `access_token` and `refresh_token` means success.

The guide's example reads the error name and handles the pending case like this:

```javascript
const errorCode = error.response?.data?.error;

if (errorCode === 'authorization_pending') {
  // User hasn't authorized yet, keep polling
  setTimeout(poll, currentInterval);
}
```